**Pre-launch checklist for a Claude API agent that uses thinking**

Run these checks before releasing an agent in which Claude reasons between tool calls and holds on to its reasoning across turns. Anthropic's small inventory agent example has this shape. Thinking here means the reasoning that Claude does before it answers.

1. **Confirm the configuration for the exact model.** Thinking is set in the request's `thinking` field, and the effect of a value varies by model. Read `capabilities.thinking.types` from the Models API to see which values are accepted. On some models, thinking stays off until `thinking` is set.
2. **Review limits and conflicts.** Requests with thinking are subject to some limits. Adaptive thinking, in which Claude skips thinking on requests it can answer directly, takes no `budget_tokens`; set effort instead.
3. **Set `display` on purpose.** The default is model-specific, and many models use `"omitted"`, which returns a signature and no text. A product that streams a thinking summary to the user, followed by the answer, needs `"summarized"`.
4. **Test the stream's quiet period.** Claude Opus 5.6 and Claude Sonnet 5.6 deliver each summary after the reasoning ends. Keep the stream open, and reset the client's or proxy's timer on every event or raise its timeout.
5. **Leave room for reasoning.** Thinking uses part of the model's context window. Measure it on realistic multi-turn runs with `usage.output_tokens_details.thinking_tokens`.
6. **Handle cut-off responses.** A request that ends with an assistant message whose last block is `thinking` gets a 400 `invalid_request_error`. Add a `user` message after it, or remove the cut-off message and resend with a higher `max_tokens`.
7. **Log for support.** Record the `request-id` response header and the whole error message.